Sofia runs developer tooling for a small startup and has one afternoon to hook Claude Code up to something useful. Her team uses many outside tools, she cannot decide which comes first, and she has never written this kind of configuration.

The issue tracker is the one to wire up first, because it is the highest-leverage MCP connector for Claude Code. An MCP connector links Claude to a tool such as GitHub, Jira or Linear, and with the tracker connected developers stop pasting tickets into their prompts. Sofia's team uses Linear, so she opens Claude Code in the repository and asks:

```
set up an MCP connector for Linear in this repo
```

Claude writes the config for her. The same request works with GitHub or Jira named in place of Linear, and the config file is `.mcp.json` at the project root.